Before each client call, a sales representative opens her customer records, copies out recent figures, checks who is attending and assembles a one-page summary by hand. She wants to ask for all of this in a chat.

The Zapier Integration for Claude, which Anthropic described in its May 1, 2025 announcement of Integrations, fits this routine. Zapier connects thousands of apps through pre-built workflows, automating processes across a software stack. With the Zapier Integration connected, Claude can access those apps and the user's custom workflows through conversation. Anthropic's own example matches her case: Claude can automatically pull sales data from HubSpot and prepare meeting briefs based on the user's calendar. She would connect Zapier to Claude and then make the request in conversation.